**Owner's guide: the publishing setting for a Claude organization's library**

Claude lets members publish skills and plugins they built to their organization's library, a shared collection for the people in that organization. Owners govern this with one setting. Four questions cover what an owner needs to know about it.

1. **Where is the setting, and what are the choices?** It is in admin settings on claude.ai, and the choice belongs to owners. The three options are named Open, Requires review, and Off.

2. **What applies if nobody has changed it?** For an organization on the Team plan, the default is Open. An owner on that plan who is content with Open has nothing to change, and an owner who prefers either of the other two options must choose it.

3. **Where do requests go when review is required?** With the setting at Requires review, requests to publish are sent to one queue.

4. **Does the setting cover only the first release?** It covers later releases too. A new version of a skill or plugin that is already in the library goes through the same setting that the owners chose.

The third and fourth answers work together. An owner who selects Requires review is setting the rule for updates as well as for first publications, so a request for a new version of a published skill or plugin arrives in the same single queue.